Graphite's AI code reviewer, which is powered by Claude, earned a 96% positive feedback rate on its AI-generated comments, according to Anthropic's Graphite case study. The case study also reported a 67% implementation rate for suggested changes, which means that 67% of the reviewer's AI suggestions led to changes in the code.